**Which of the three specialists was picked?**

A game studio's tools programmer, Mateo, has given his Claude Agent SDK application three specialists: `style-checker`, `security-scanner` and `test-coverage`. His log prints "delegated" each time Claude hands off work, and he has been guessing from the final text which one did the job.

Guessing is unnecessary. These specialists are subagents, separate agent instances that Claude invokes through the Agent tool, and the tool call names its target. The input of the Agent `tool_use` block has a `subagent_type` field that tells which subagent was invoked. In TypeScript, for a content block taken from a streamed message, Mateo reads it as `block.input.subagent_type`:

```typescript
if (block.type === "tool_use" && (block.name === "Task" || block.name === "Agent")) {
  console.log(`Subagent invoked: ${block.input.subagent_type}`);
}
```

The Python SDK equivalent on a `ToolUseBlock` is `block.input.get('subagent_type')`. The condition accepts `"Task"` too, because older SDK versions used that name.